# Troubleshooting: plugins, MCP tools or review status missing in Claude Desktop

These entries cover managed Claude Desktop deployments on v4.23118.0 (2026-11-05) and v5.1231.0 (2026-11-10).

## Organization plugins no longer load

Look for `organizationPluginsUrl` in the configuration. Version 4.23118.0 removed that key as a breaking change. Plugins that it installed stop loading, and leaving the key set does not bring them back. Move to `allowedPluginMarketplaces`, its replacement.

## No managed MCP server starts, and plugins' MCP tools are blocked

Search `managedMcpServers`, the list of managed MCP servers, for a repeated name. The v5.1231.0 notes stated that a pair of entries with the same name makes the entire list unreadable. Keep one entry per server.

If the names are unique, every entry may have been dropped, which also makes the app block plugins' MCP tools. Check each one as described next.

## One local server is missing on all devices

This applies to a local entry that has no `command` of its own and relies on `platformOverrides`, its per-operating-system values. As of v5.1231.0, two mistakes dropped such an entry on every device:

- `win32`, `darwin` or `linux` carries other values, for example `args`, without a `command`.
- `platformOverrides` includes a name outside those three, for example `windows`. The entry survives this only when all three valid names have a `command`.

## The Code tab shows no GitLab or Gerrit status

Check `disableNonessentialServices`. Version 4.23118.0 extended it so that it also stops the Code tab from reading the status of GitLab merge requests and Gerrit changes. The change left GitHub unaffected, so GitHub status that still appears does not rule this key out.